**I moved the environment name and client version from `system` into a header we regenerate on the first user message. Fixed?**

The problem only moved. Preserved thinking on Claude API models like Claude Fable 5.2 checks every message before a thinking block as well as the `system` prompt, so a re-rendered opening message breaks the match too. Per-session and per-request facts must come out of both places: date and time, the user or account line, working directory, environment, instruction files only you control, feature flags, and model and client version. State them once, in the first user turn or a `role: "system"` message appended after it, leave that text exactly as sent, and report later changes in new appended messages.